"One of the highest performing models on our evaluations" is how Niko Grupen, Head of Applied AI at the legal AI company Harvey, described a model that Harvey assessed for its platform expansion. He was speaking of Claude, with no version specified. Harvey's finding was that Claude earned one of the top scores on BigLaw Bench, the company's proprietary evaluation of how well AI completes real-world legal tasks.